A PDF that contains form fields can be completed interactively, with live visual feedback as the fields are filled. In PDF Viewer, the Claude marketplace plugin for viewing, annotating and signing PDFs in a live interactive viewer, this task has its own slash command. A user with a PDF form to complete would turn to `/fill-form`.